An engineering manager committed a shared Claude Code settings file pointing at his team's Claude project. In the spend report, only his own coding counts toward it, and his five developers appear elsewhere.

His project is private, which explains the result. With project tags in Claude Enterprise, Claude Code and Cowork usage on a user's own computer only counts toward a project that user can open. Otherwise the usage shows as "Not in a project," or as "No tag" when spend is grouped by a tag.

He has two fixes when a shared settings file names a private project. He can share the project with everyone who uses the file, knowing that anyone he shares it with can see its contents. Or he can use a separate project just for tracking spend, one the developers can open, and point the settings file at it.